**Q: Connector and plugin activity for an org. TypeScript. Which methods?**

Both sit in the beta organization analytics resource of the Anthropic TypeScript SDK, each with its own `list` method.

```ts
const connectors = await client.beta.organization.analytics.connectors.list({ ...params });
const plugins = await client.beta.organization.analytics.plugins.list({ ...params });
```

Connector activity comes from GET /v1/organizations/analytics/connectors and arrives as a `BetaAnalyticsConnectorActivitiesPageCursor`. Plugin activity comes from GET /v1/organizations/analytics/plugins and arrives as a `BetaAnalyticsPluginActivitiesPageCursor`.

Be careful with the plugin call: `client.beta.organization.plugins.list`, with no `analytics` in the chain, is another method. It hits GET /v1/organizations/plugins and returns `BetaPluginsPageCursor`, not the activity type.